Even a product with no open-ended prompting needs an eligible customer once that customer asks to hold the key and bucket. Whether the offering is promptable (open-ended prompts in, open-ended output back) makes no difference in this case. As the company serving Claude, you onboard the customer until Anthropic approves, and setting up their bucket and key comes next. The rule belongs to Enterprise Frontier Safeguards (EFS), a beta feature for customer traffic that sends safety data to a bucket held by you or the customer.